**Q: First eval round for my Agent Skill is done. What's the cycle from here?**

Your inputs are the eval signals: failed assertions (pass/fail checks on the output), human feedback, and execution transcripts (full logs of each run). The iteration loop has five steps:

1. Give those signals and the current `SKILL.md` to an LLM and ask it to propose improvements.
2. Review the proposed changes and apply them.
3. Rerun all test cases in a new `iteration-<N+1>/` directory.
4. Grade the new results and aggregate them.
5. Review with a human, then repeat.

Step 3 covers every test case, including those that passed, and each pass through the loop gets its own directory in the eval workspace.